Collecting bills from an inbox or uploaded files, assigning each to the correct account and lining up who gets paid is the work of `ap-processor`, a skill in Claude's Small Business plugin. It reads from Zoho Books, Xero, Ramp, Notion, NetSuite, Intuit QuickBooks, Gmail or Expensify. When the job also includes confirming that enough cash is available and preparing the payment run for approval, the skill to use is `/pay-the-bills`, which runs `ap-processor` along with `cash-flow-snapshot` and `month-end-prep`.